While drawing a network diagram for a planned Claude Code rollout on Amazon Bedrock, an infrastructure engineer named Oleg pauses over one arrow. A piece of Anthropic-built software will sit between developers and the model provider. Should he draw a line from it to Anthropic?

That depends on one configuration choice. Anthropic states that the Claude apps gateway, its self-hosted control plane for Claude Code introduced on June 29, 2026, does not send inference traffic or usage data to Anthropic unless it is configured to use the Claude API.

The gateway can route inference to the Claude API, Amazon Bedrock, or Google Cloud. If Oleg's setup uses only Amazon Bedrock, his diagram shows inference going there and usage metrics going over OTLP to a collector his company operates. Configuring the Claude API is the exception Anthropic names.